**Server-side fallback: GA or beta? Which header, which platforms?**

It's beta. Server-side fallback, the Claude Platform feature that retries a refused request on another model within one API call, is turned on with the beta header `server-side-fallback-2026-07-01`. Two platforms offer it, both at beta status: the Claude API and Claude Models on Google Cloud (Anthropic managed).

With the Python SDK, the header value goes in the `betas` list of the beta Messages method:

```python
client = anthropic.Anthropic()

stream = client.beta.messages.create(
    model="claude-opus-5-6",
    max_tokens=1024,
    fallbacks="default",
    messages=[{"role": "user", "content": "How do I prevent buffer overflows in C?"}],
    betas=["server-side-fallback-2026-07-01"],
    stream=True,
)
```

Note that the call is `client.beta.messages.create`, and that the `fallbacks` field travels in the same request as the header.